Collecting the replies from a submitted Message Batch waits on one condition: the batch's `.processing_status` equals `'ended'`, which means that it has been processed. Replies then come one entry at a time, with the content at `entry.result.message.content`, read only after confirming that the entry's result type is `"succeeded"`. In the Anthropic Python SDK, the entries come from `client.messages.batches.results()`.

```python
import anthropic

client = anthropic.Anthropic()
result_stream = client.messages.batches.results("batch_abc123")
replies = []
for entry in result_stream:
    if entry.result.type == "succeeded":
        replies.append(entry.result.message.content)
```